Mei built a company Q&A agent in Claude Cowork, and word got around. Colleagues now send her their questions so that she can run them and paste back the reply, which has made her the new bottleneck.

There are two ways to hand the "Ask the Company" agent to others. Once it answers her test questions well, Mei can publish it as an artifact, giving anyone in the organization one link to ask. She can also share the `/ask-the-company` skill workspace-wide. The skill carries her sources, her confidence rules and her routing table, meaning the reference files such as the service catalog and team directory that tell Claude where to look. With it shared, every engineer asks the same way, and the answer to "how do I…" no longer depends on who happens to be in the channel.